To keep a checking agent from just agreeing with the agent that reported a bug, teams should hide the finder's reasoning from it. In practice that means a fresh container, no filesystem in common and no conversation history carried over. The checker gets the codebase plus either the written finding or the proof of concept, and it then hunts for overlooked mitigations: validation upstream, authentication gates, type constraints, code that cannot be reached. This independent verifier design is what Anthropic recommends in "Using LLMs to secure source code," its May 2026 guide to vulnerability work with Claude Opus.